**My hunch is that Claude Cowork gets more useful the more tools you hook up to it. Has any customer said so?**

Airtree has. Jackie Vullinghs, a Partner at the venture capital firm, told Anthropic: "Claude Cowork's value scales with the number of systems you connect it to." Vullinghs offered a personal example, having built a personal CRM with Claude Code and connected it to Cowork so that others on the team can query it. The observation is Airtree's own experience, from a firm whose main pain point before Cowork had been information scattered across many tools, including Google Workspace, Slack, Notion, and Affinity.